To save money, a cycling-coach app plans to run Claude Opus 5.5 at its `low` effort level and keep a frontier model on call to rescue the hard training-data questions. The developer wants to know whether that bargain has been tried.

It has, with a poor result. The setup is the advisor strategy, turned on with the beta advisor tool, where the working model (the executor) decides when to consult. On the Chartography benchmark, Anthropic paired Claude Opus 5.5 at `low` with a Claude Fable 5.1 advisor. The executor called the advisor on 1 of 300 tasks. The pairing cost about the same as running alone and scored 61.7, which is 7 points below the executor alone and beyond run-to-run noise.

Before shipping, the developer should measure the consult rate on the app's own questions and compare scores with and without the advisor.